**Q: People keep mentioning an "Anthropic profile" in connection with Claude Code login. What is that, and where on my machine would I find one?**

An Anthropic profile is a credential configuration file with a name, and Claude Code can use one as its source of authentication. Profiles live in the Anthropic configuration directory. On macOS and Linux that directory defaults to `~/.config/anthropic`, and on Windows it defaults to `%APPDATA%\Anthropic`. Those paths are defaults, so start your search there. The profile files themselves sit in the `configs/` folder inside that directory.